How many markers does a stock-photo search agent need? Its developer started tagging every function definition and every search result, assuming each piece had to be saved individually.

For these parts of a Claude Messages API request, prompt caching needs two markers. One `"cache_control": {"type": "ephemeral"}` on the last entry of `tools` covers all tool definitions. Another on the final user message's text block caches the conversation incrementally, including earlier assistant `tool_use` turns (Claude's function calls) and user `tool_result` turns (what the functions returned).

```python
tools[-1]["cache_control"] = {"type": "ephemeral"}

messages.append({
    "role": "user",
    "content": [{
        "type": "text",
        "text": "Now find similar shots taken at dusk.",
        "cache_control": {"type": "ephemeral"},
    }],
})
```

This Python code leaves the `tool_use` and `tool_result` blocks unmarked, and they are cached as part of the prefix. On the next turn the conversation marker moves to the new final message. Supported models include `claude-opus-5-6`.